Understanding of biological concepts was where Claude stood apart when the same tasks were given to different models, in the account of Huang quoted by Anthropic. Huang called that understanding "superior" and said Claude "clearly has extensive biological knowledge embedded in its training." This assessment is Huang's own, and it was the first of three factors that led the team behind Biomni, a Stanford-built biomedical research agent, to choose Claude.